Four values have to be placed in the URL when archiving a vault credential through Google's cloud: the project, the workspace ID, the vault ID and the credential ID. Project and workspace come first, ahead of the `invoke` segment:

```
POST https://claude.googleapis.com/v1/projects/$ANTHROPIC_GOOGLE_CLOUD_PROJECT/locations/global/workspaces/$ANTHROPIC_GOOGLE_CLOUD_WORKSPACE_ID/invoke/v1/vaults/$VAULT_ID/credentials/$CREDENTIAL_ID/archive
```

This address is how Google Cloud (Anthropic managed) offers Archive a Credential, a beta endpoint of the Claude API.